400 Bad Request from the Compliance API does not mean broken syntax. The request was syntactically valid, but either the server rejected a parameter or a header, or the Compliance API is not enabled for the organization. Retrying unchanged is not the remedy. Fix the cause that the message names, or enable the API if the message says it is not enabled, and then resend. One case differs: a transcript page that is too large (`transcript_page_read_limit_exceeded`) can occur with valid parameters, and the same request should not be resent.